**Q: There's one plugin in a marketplace that we want gone, even for people who already installed it. Do I have to drop the whole marketplace from Claude Desktop on 3P?**

No, mark that plugin `not_available`. In an `allowedPluginMarketplaces` entry with `installationPreference` set to `by_plugin`, the `plugins` map gives each plugin one of four values: `available`, `auto_install`, `required` or `not_available`. The last one hides the plugin and stops it for users who have it.

```json
{
  "source": "github",
  "repo": "acme/plugins",
  "installationPreference": "by_plugin",
  "plugins": { "old-helper": "not_available" }
}
```

Plugins covered by neither a name nor the `*` wildcard are available, unless your own server marks them. Update all devices first, since an older version adds no plugins and keeps those it has.